During a live auction, a bidding assistant slips operator notices into the chat, such as "lot 14 has been withdrawn," along with reminders meant for one turn only. A cleanup job then deletes stale notices and tidies the wording of others, on the theory that old instructions confuse things.

Switch the cleanup off. On the Claude API, notices like these are mid-conversation `role: "system"` messages, and the one-turn reminders are turn-scoped messages that get cleared. Neither kind breaks the preserved-thinking prefix check, the test that the conversation before a replayed `thinking` block is unchanged, on one condition: they are left in place and replayed verbatim. Store each message as sent and include it at the same position in every later request, even after a turn-scoped one has been cleared. When lot 14 returns, append a new system message rather than rewriting the old one.